**Q: I assume the Nansen plugin for Claude only covers Ethereum-type chains, so Bitcoin is out. Right?**

No, Bitcoin is covered. According to its Claude marketplace listing, the Nansen plugin works across major chains, including Ethereum, Solana, Base, Arbitrum, BNB Chain, Hyperliquid and Bitcoin. The word "including" means those seven are named examples of the major chains covered. With the plugin added, a user can ask Claude about a token, about a wallet, or about what Smart Money (a group of market participants that Nansen tracks) is doing. Claude then answers using live Nansen onchain data, meaning blockchain data supplied by Nansen.